`ant beta:vaults:credentials create` is the `ant` CLI command that adds a `wag` credential to a vault, for workload authorization grants in Claude Managed Agents (a by-request Claude API beta). Substitute your own vault ID, MCP server URL and scopes:

```bash
ant beta:vaults:credentials create \
  --vault-id vlt_011CZkZDLs7fYzm1hXNPeRjv \
  --display-name Tickets \
  --auth '{type: wag, mcp_server_url: "https://mcp.example.com/mcp", scope: "tickets:read"}'
```

Supply the `auth` object with the `--auth` flag and not through standard input, since some `ant` releases silently drop a `scope` that arrives on standard input.